**Q: I'm the agent who picks up tickets after triage. In the output of the ticket-triage skill from Anthropic's customer-support plugin, which parts are for me and which are for the customer?**

Internal Notes is written for you. It holds additional context for the agent picking up the ticket, reproduction hints if the issue is a bug, and escalation triggers to watch for. The Suggested Initial Response is the customer-facing part: a draft first reply that acknowledges the issue, sets expectations and provides a workaround if one is available. Key Details lists the customer's name or account if known, the impact, the workaround status (Available, Not available or Unknown), related tickets if any were found, and whether the problem is a known issue.